Getting Claude to orchestrate many subagents through a script, when calling it from the Claude Agent SDK in Python, involves one permission and one request. The request is ordinary wording in the prompt, along the lines of "use a workflow to…". The permission is an entry for the `Workflow` tool in `allowed_tools`. Together they launch a dynamic workflow, provided that the bundled Claude Code CLI is v2.1.154 or newer, as it is from `claude-agent-sdk` 0.2.90 on.